# Worked example: building and testing an untitled multi-select enum

Model Context Protocol (MCP) proposal SEP-1330, created 2025-08-11, added multi-select enums so that elicitation can let a user choose several entries. This example builds one according to `UntitledMultiSelectEnumSchema` from the proposal's meta-schema. SEP-1330 is a Final, historical record, and the current MCP specification is authoritative.

**Step 1: the outer object.** Two properties are mandatory: `type`, set to `"array"`, and `items`. You may add `title`, `description`, `minItems` and `maxItems`, where the last two are numbers no lower than 0. Nothing else is allowed, because the definition sets `additionalProperties: false`.

**Step 2: the `items` object.** It holds exactly two properties, both required: `type`, set to `"string"`, and `enum`, an array with one or more strings.

```json
{
  "type": "array",
  "title": "Color Selection",
  "description": "Choose your favorite colors",
  "minItems": 1,
  "maxItems": 3,
  "items": {
    "type": "string",
    "enum": ["Red", "Green", "Blue"]
  }
}
```

**Step 3: test at two levels.** The SEP-1330 authors used stored validations in the JSON Schema Validator at jsonschemavalidator.net. They ran each example schema against the proposed `EnumSchema` meta-schema, then ran valid and invalid values against each example schema. To follow that pattern here, try `["Red", "Green"]` as a correct selection and `["Purple"]`, which is not in `enum`, as an incorrect one.

The authors applied a correct and an incorrect selection to untitled multi-select and to four other varieties: titled multi-select, untitled single select, titled single select and legacy titled single select.